Luis, a student, has just added `"spellcheck": { "enabled": true }` to `~/.claude/settings.json` and installed aspell on his `PATH`. To test it, he types "recieve" into the Claude Code prompt and waits. No mark appears, and he assumes the setup failed.

The missing piece is a space. Claude Code's spell checking leaves the word he is still typing alone until he moves past it. Once he pauses, it underlines the words that his checker's dictionary doesn't know.

The proper test is therefore to type a misspelled word followed by a space and see whether Claude Code underlines it. If the word stays unmarked even then, Claude Code may be unable to keep a checker running. Starting `claude --debug`, typing a word, and reading the `[spellcheck]` lines in `~/.claude/debug/<session-id>.txt` shows why.